A Zoom administrator configured broad permissions for an older REST integration and assumes the same list will cover an agent using the Zoom plugin for Claude. She asks which permissions the new app needs.

According to the plugin's `zoom-mcp` skill, the old list is the wrong starting point. Zoom MCP uses MCP-specific granular scopes, and that set is not the same as the older broad REST scopes. The key scopes for the main Zoom MCP server are:

```text
ai_companion:read:search
meeting:read:search
meeting:read:assets
cloud_recording:read:list_user_recordings
cloud_recording:read:content
docs:write:import
docs:read:export
```

She compares her app's configuration against these seven names instead of copying the REST permissions. The app in question is a General app with user-level OAuth, which is the path the skill documents for MCP tool use.